The Clear Street plugin in the Claude marketplace includes a group of tools for a user's Clear Street account. Among them are `list_accounts`, `get_account_balances`, `get_account_positions`, `get_orders`, `get_order_by_id` and `get_portfolio_history`. These names appear in the tool list on the plugin's marketplace page and correspond to the account information the listing describes, such as balances, positions, orders and portfolio history.